How does a client know it has reached the end of a list in Claude Managed Agents (beta)? On endpoints that use `page` cursors, the signal is a `null` in one response field. Any other value in that field is an opaque cursor pointing at further results, and sending it back as the `page` query parameter retrieves them. A script that exports every session through `GET /v1/sessions` therefore keeps requesting until the value turns `null`. That field is `next_page`.